# The Life Cycle of a Claude Tag Rollout

Claude Tag lets a team work with Claude in shared channels, where Claude acts under an identity: a set of connections and skills defined by an admin. Anthropic's guidance can be read as a sequence of stages.

**Start.** Anthropic advises beginning with a baseline profile in a few channels. It reports that the teams getting the most out of Claude are generous with access at the outset and then pare it back depending on their organization's admin preferences.

**Use.** The case for breadth comes from Anthropic's own experience. Running Claude Tag internally, the company found that its value compounds with access to tools and context, with each connected system making every other one more useful. Claude can take a thread from Slack, a doc from Drive, a ticket from a tracker and a query from a warehouse and combine them into a single answer that none of those tools could give alone.

**Review.** The next step in Anthropic's advice is to read the audit trail. Every routine, every memory write and every network call made with agent credentials is on record. Each connected system's logs show those actions too, because Claude operates through its own service accounts.

**Extend.** Access is widened where the work justifies it, in Anthropic's words "one deliberate grant at a time."

**Revoke.** When access needs to end, revoking the identity cuts off Claude everywhere that identity was used. Anthropic says this is much less effort to manage than the alternative of auditing individual agent actions across dozens of user accounts.